**Q: Claude API problem, I'm a Console Admin. How do I open a ticket?**

Use the support messenger inside the Console. Log in to your Console account, click your initials or name in the lower left corner, and select "Get help" from the menu. The messenger opens in the lower right corner of the Console.

From there you can search help resources or chat with Fin, Anthropic's AI support bot. Click "Send us a message," click "Accept," select your issue from the options, and provide additional details when prompted. If the issue needs more investigation or input from the Product Support team, Fin passes it along. The team's reply appears in that conversation, and a copy goes to the email address on your account.